**Q: Was there a talk at Code w/ Claude 2026 that just rounds up the recent Claude Code changes? I'd rather watch one short thing than piece it together myself.**

There is one. "What's new in Claude Code" is a session of Code w/ Claude 2026, and it is billed as a twenty-minute summary of what's new in Claude Code. Its description names three things it covers: what shipped, why Anthropic built it, and how to get started. That gives you the new releases, the reasoning behind them, and a starting point for using them, all within a single twenty-minute session from the 2026 event.